**Audit worksheet: features in use on release 0.20.0**

Complete this worksheet before redeploying an older release of self-hosted Claude Managed Agents. Every action must happen while 0.20.0 is still running.

**Line 1. Does any agent have a session advisor?** Remove the advisor from each such agent. The old release can't start sessions for an agent that keeps one.

**Line 2. Does any agent have `multiagent_20261001` as its `multiagent` type?** The old release refuses that agent's sessions or drops its subagents. Record whether the agent has subagents, then act:

| Agent | Change |
| --- | --- |
| Has subagents | Set the `multiagent` type to `coordinator`. |
| Has no subagents | Remove `multiagent`. |

**Line 3. Do any sessions use async tools?** Their turns can fail on the old release. Let each session finish, and archive it afterward.

**Line 4. Do agents produce Files API outputs?** The old release can't serve them, so the order matters. Stop giving agents work, let sessions finish, and download the outputs that you need. Only after the download should clients stop sending the `self-hosted-files-2026-12-09` beta, which the old release can refuse.

**Line 5. Is the target 0.16.x or earlier?** If so, finish any task that you need from long Claude Haiku 4.5 sessions. On those releases, such a session with more than 200,000 tokens of history ends permanently at its next turn.

**Not on the worksheet: scheduled deployments.** They can remain as configured. They won't run, however, until the deployment is upgraded again.